**What comes back after retrieving an RBAC Group**

A successful lookup of an RBAC Group by ID in the Claude API answers with status 200 and a JSON body. In the sample reply, that body gives the group's `id` and `name`, an array called `role_ids`, the strings `source_type` and `type`, and the two timestamps `created_at` and `updated_at`. This body is an `RBACGroup` object, the return type of the Get RBAC Group endpoint (`GET /v1/organizations/rbac_groups/{rbac_group_id}`). Only Claude Enterprise organizations have the RBAC Groups API.